**Q: My C# fallback entry is just a model name. After a 400, Claude's refusal handler skipped the second try without the token that our Go service makes. Why?**

A: The two SDKs use different conditions in the client-side refusal fallback middleware (beta). On non-streaming requests, when a retry carrying a credit token gets a 400 error, Go and PHP send it once more without the token, and they raise the error if that doesn't resolve it. C#'s `BetaRefusalFallbackHandler` makes that extra attempt only if the retry had a token and the entry has fields other than `model`. A model-only entry doesn't qualify, so C# goes straight to the next entry, and it raises the error if that entry was the last.